A belief that AI in the classroom makes teachers more important, not less, led one education nonprofit to place a teacher review step, with room for edits, between AI-generated feedback and the student. That nonprofit is Pratham, and the system is its Anytime Testing Machine, which uses Claude. According to teachers, having grading automated leaves them free for targeted instruction rather than administrative work. Sravana Chandra, Pratham's AI Lead, said that remaining the final evaluators makes them feel empowered.